**Prompt caching: when the savings begin**

Prompt caching on the Claude API stores repeated request context so that later requests can reuse it. The first request receives no discount. Savings start with subsequent requests, which pay much less for the cached portion. The price of a cache read, meaning the reuse of cached content, differs by model, so no single discount figure applies across all Claude models. In the Python SDK, a top-level `cache_control={"type": "ephemeral"}` enables automatic caching.